Some causes of invalidated thinking on Claude's preserved-thinking models (Claude Fable 5.2 and Claude Mythos 5.2 among them) disappear after a single fix, while others return in each conversation that gets far enough to trigger them. The check behind these breaks requires the content before a `thinking` block to stay as first sent. The repeating causes deserve measurement before any decision and are ranked tier 3 (recurring) and tier 4 (stop). Those settled once are tier 0 (fine, not an edit), tier 1 (accidental) and tier 2 (fixable) on the severity scale.